Two data engineers share a project in which a script logs each tool call that Claude Code makes. Dana's log keeps its entries when she interrupts a turn by sending a message. Olu's log has gaps at exactly those moments, and sometimes a half-written line.

The logger is a `PostToolUse` hook, a handler that Claude Code runs after a tool completes, and the thing to compare is the version on each machine. Before Claude Code v2.1.319, these hooks didn't start after the turn was interrupted with a message, and a hook already running was stopped.

From v2.1.319, if `Ctrl+Enter` ends the turn while a tool is running and the tool finishes, the hooks run on its result and have 10 seconds. `Esc` cancels them at once, and in some cases `Ctrl+Enter` does the same.